**Q: I came across something called Boltz in the Claude plugin marketplace. Is that for molecular and protein work, or am I mixing it up with something else?**

You have it right. Boltz is a plugin listed in the Claude plugin marketplace on claude.com, and it is meant to be used from Claude Code. Its listing describes it in one line: "Predict structures, screen molecules and proteins, and design binders with Boltz from Claude Code." That covers three kinds of task: structure prediction, screening of both molecules and proteins, and binder design. With the Boltz plugin, you carry out those tasks with Boltz while working in Claude Code.